**Fallback approaches for Claude API refusals**

A fallback approach is the method an application uses to retry a request on another Claude model after the Messages API returns `stop_reason: "refusal"`. The choice has to be one that both the developer's platform and the model support. Building the retry by hand is one option, and it can mean paying the prompt-cache cost twice. Fallback credit can prevent that double charge, provided the setup is one where fallback credit works.